The admin at an accounting practice plans to view Claude usage by client, but two things worry him. Staff might type the same client's name in three different ways, and some might start a project without labeling it at all. The practice runs Claude Desktop on a third-party cloud.

Cowork usage tags, in beta for Claude Desktop on third-party clouds, offer a control for each worry. Usage tags are labels, such as client, that people fill in on their Cowork projects and that an admin defines with the `usageTags` key in the Claude Desktop configuration.

For spelling differences, he can set a list of values for people to pick from, such as the practice's client names. For missing labels, he can require a tag before someone creates a Cowork project. Both controls are options that an admin can choose to set.